**Is an "all pods may use DNS" policy a problem for agent sandboxes?**

*Our cluster has a standard network policy that lets every pod query cluster DNS. We're adding self-hosted Claude Managed Agents on the same Kubernetes cluster. DNS seems harmless, so can that policy stay as it is?*

Not if you use the `closed` or `gateway` egress mode. A policy that grants cluster DNS to all pods covers the sandbox pods too, and code inside a sandbox can send data out in its lookups.

When `egress.mode` in `cma-values.yaml` is `closed` (servers and dispatcher only) or `gateway` (listed hosts through the egress gateway), exclude the sandboxes from every such policy. The pods to exclude carry the label `anthropic.com/role: sandbox`.